The Epiq Discover tools for Claude accept names as input and resolve them server-side. Six kinds of object on the Epiq Discover eDiscovery platform can be referred to by name: a project, a saved search, a folder, a tag, a coding form and a production template. If a name is ambiguous, the tool returns the list of candidates it could refer to.